Some output is still output: when a response in an eval of a Claude application stops because it reached its output cap, the attempt has produced text and is therefore recorded as a result row. Averaging it in as an incorrect answer would blame the model for a configured limit. The runner avoids that by saving the `stop_reason` on the row and flagging the `max_tokens` cutoff with `status: truncated`, so the answer is tallied and shown without being scored as wrong.